**Worked Example: Tracing the Contracts Skill's Data in Claude for Healthcare**

A developer is working with the contracts skill in Claude for Healthcare, Anthropic's experimental healthcare plugin from the GitHub repository anthropics/healthcare. The skill, `skills/contracts`, answers questions across contract documents with verified citations. Four questions come up, and the plugin's conventions file, `plugins/healthcare/CLAUDE.md`, answers each of them.

*Which folder holds the data?* The developer first guesses that the folder carries the skill's name. The convention says otherwise: a data folder is named for the component, and the component is the server rather than the skill. For the contracts skill, the server writes to `documents/`.

*What if the data should live somewhere else?* By default the parent directory is `~/.claude/data/healthcare`. The developer can override it with the environment variable `$CLAUDE_HEALTHCARE_DATA`. Since each component adds its own name to whatever parent is in effect, the contracts skill's server then writes to `documents/` inside the directory that the variable names.

*Does each subagent need its own write permission?* No. With the default location, the user adds `~/.claude/data/healthcare` to `sandbox.filesystem.allowWrite` in `~/.claude/settings.json` once. That setting is inherited by subagents and by Workflow workers.

*Could output be saved beside the plugin's own files instead?* The conventions rule this out: nothing is ever to be written under the plugin install path. That path is a versioned cache that gets wiped on upgrade, so anything the developer stored there would disappear when the plugin is upgraded.